The Claude API's memory tool (`memory_20250818`) enables just-in-time retrieval. Prior knowledge stays in the external `/memories` directory instead of being loaded in full into the first prompt, and the agent pulls the relevant pieces on demand. In the Claude Cookbook context engineering tutorial (March 20, 2026), a follow-up research session started at 1,952 tokens of context, listed `/memories`, and then opened the one notes file that an earlier session had written.